**If protected health information lands in a Claude Tag channel**

Protected health information (PHI) should never be submitted to Claude Tag, Claude's Slack product for Team and Enterprise plans, because it isn't HIPAA-eligible. If some lands in a channel Claude Tag can read, two tracks run together. One is your organization's own legal-hold, retention, HIPAA and incident-response obligations. The other is Anthropic's procedure, and any email you send Anthropic under it must not contain the PHI. That procedure is Anthropic's steps for PHI posted where Claude can read it.